**Do you need to install Claude Code before building an SDK agent?**

For most setups, no separate Claude Code install is required before running an agent from Python or TypeScript code, although some installs are exceptions and do require one. The extra step is usually unnecessary because a native Claude Code binary comes bundled inside the package itself. Both language versions of the Claude Agent SDK include that binary.